**The `user` object in List User Activity**

`user` identifies the person that a row describes in responses from the Claude API's beta List User Activity endpoint (`GET /v1/organizations/analytics/users`), which Claude Enterprise organizations call with a `read:analytics` API key. Its type is `BetaAnalyticsUser`, and it has three fields:

- `type`: always `"user"`
- `id`: a tagged user identifier, such as `user_...`
- `email_address`: the user's email address

On rows aggregated across users, `user` is null.